**Linking Claude to a Wyatt workspace**

Someone who keeps documents, tasks, context, and background agents in a Wyatt workspace, and wants to work with them through Claude, needs a link between the two. The Claude marketplace offers one among its plugins. Its description reads: "Connect Claude to your Wyatt workspace to work with documents, tasks, context, and background agents." This plugin, marked "Anthropic verified", shares its name with the workspace and is listed as Wyatt.